Trusted-device protection on a claude.ai project takes that project outside what the Admin API's project tag endpoints serve. Those endpoints, a beta feature for eligible Claude Enterprise organizations, read and set project tags, the labels (for example `team` set to `legal`) that classify usage and cost. When a request names a project protected with trusted devices, the response is a `404` error, and its tags can be neither read nor set this way.